# Code review: a Python worker and its runbook

The change under review adds a worker for Claude Managed Agents in a self-hosted sandbox, built with `EnvironmentWorker` from the Python SDK. The worker downloads attached memory stores and syncs them. Here `client` is an `AsyncAnthropic` instance, and the ID and key come from environment variables.

```python
worker = EnvironmentWorker(
    client,
    environment_id=environment_id,
    environment_key=environment_key,
    workdir="/workspace",
    memory_sync_interval=10,  # seconds
    memory_sync_deletions="log_only",
)
```

The code is fine. Four statements in the runbook need correcting.

**"A successful `edit` call means the memory is saved."** The call changes only the local copy. On a `read_write` store, a conflict at the next sync can discard the agent's edit or deletion after the call has succeeded. The agent gets no notice, so the runbook should point operators to the warning in the worker's log.

**"With `log_only`, a memory removed from the store stays removed."** That option governs whether local deletions propagate to the store, and it leaves uploads alone. If the agent changed the file since the previous sync, the worker rebuilds the deleted memory from it.

**"Self-hosting gives us zero data retention (ZDR)."** Managed Agents isn't ZDR-eligible except when self-hosted under Legacy ZDR. Sessions hold state, and a transcript stays until you delete it.

**"HIPAA status varies by sub-feature."** All Managed Agents sub-features are ineligible, including these memory stores. The ZDR and HIPAA terms cover `/v1/agents`, `/v1/sessions` and `/v1/environments`.

Please also record that the feature is in beta on all models and requires the header `managed-agents-2026-04-01`.